`RespondToAccountComplianceReviewCase` authorizes a principal on Claude Platform on AWS to respond to a Safety Case, and a response closes the case. It is one of four IAM actions for the Safety Cases API, which teams use to review messages flagged by automated safety monitoring. This action does not authorize reading message content. The prompts and responses of flagged messages are readable only with `RevealAccountComplianceReviewItem`.